**From alert to fix PR, with a person approving the merge**

On-call engineers can have an agent handle the start of an incident while they keep the final say. A firing alert sets the agent to reading logs and runbooks, identifying the root cause and opening a fix pull request, after which it holds until a human approves the merge. The Claude Cookbook implements this flow in its April 2026 recipe "Build an SRE incident response agent with Claude Managed Agents".